**`AnthropicError` versus builtin exceptions in the Anthropic Python SDK**

`AnthropicError` subclasses are for errors caused by logic specific to the SDK or the API, according to the CLAUDE.md contributor guide of anthropics/anthropic-sdk-python. Its examples are credentials, a region or a project that can't be resolved from the arguments, the environment and cloud config, a failed token exchange, and a missing extra. An error that any Python library would raise the same way uses the builtin: `TypeError` for an argument of the wrong type, and `ValueError` for an out-of-range value or for arguments that can't be combined.